An atlas project has handed a bioinformatician about 300,000 cells to integrate, and she wonders whether the training settings she used on smaller studies still fit. The scRNA-seq integration reference in the scvi-tools skill, part of Anthropic's bio-research plugin, gives separate advice for large datasets of more than 100k cells. For scVI, the unsupervised model that removes batch effects, it suggests `max_epochs=100` because fewer epochs are needed, `batch_size=256` for larger batches, `train_size=0.9` so that less data goes to validation, and `early_stopping=True`.

```python
model.train(
    max_epochs=100,      # Fewer epochs needed
    batch_size=256,      # Larger batches
    train_size=0.9,      # Less validation
    early_stopping=True
)
```

All four settings are arguments to `model.train`. Her 300,000 cells are well past the 100k threshold, so the suggestion applies to her atlas.